**Q: My app needs to show which Zoom Rooms a signage playlist is published to, plus what's in the playlist. Which OAuth scope covers that?**

One read scope covers both. According to the granular scopes reference in the Zoom plugin for Claude (anthropics/knowledge-work-plugins), the scope is `zoom_rooms:read:digital_signage_library_playlists:admin`, also listed in a `:master` form as `zoom_rooms:read:digital_signage_library_playlists:master`. It is mapped to four Digital Signage library endpoints: "List Digital Signage library playlists", "Get Digital Signage library playlist", "Get Digital Signage library playlist content items" and "List Digital Signage library playlist published rooms". The last two are the calls for a playlist's items and the rooms it is published to.